Porting a ski-resort snow-report assistant to Go seemed mechanical: take the working cURL requests and a colleague's code in another language, capitalise the field names, and compile. The developer soon has a file full of guessed identifiers.

For Claude Managed Agents, that method is unreliable. Method, namespace, type and field names in the Anthropic Go SDK cannot be extrapolated from cURL request shapes or from another language's SDK. A session's `agent` value shows why, since Go wraps it in a union struct:

```go
Agent: anthropic.BetaSessionNewParamsAgentUnion{OfString: anthropic.String(agent.ID)},
```

Names can also differ between releases: the variant for a specific agent version is `OfBetaManagedAgentsAgent`, but Go SDK 2.16.0 and earlier call it `OfBetaManagedAgentsAgents`.

For any binding or behavior he hasn't seen in Go, the developer looks it up in the Go SDK repository (module `github.com/anthropics/anthropic-sdk-go/v2`) or the relevant documentation page, which are the authority, and replaces each guess.